**Which PowerShell runs the script**

Renee, a desktop engineer at an insurance brokerage, does her daily scripting in PowerShell 7. She is writing a `.ps1` file that will put a team budget above the message box in Claude Desktop on third-party (3P), and so far she has tested it only in her usual shell.

The feature is the status line, one line of text printed by the program named in `sessionStatusLine` (Claude Desktop 4.4212.0 or later). On Windows, a `.ps1` status line script runs in Windows PowerShell, not PowerShell 7. Renee therefore writes and tests the script in Windows PowerShell before rolling it out. She installs it under `Program Files` on the drive where Windows is installed and doubles each backslash in the JSON:

```json
{ "sessionStatusLine": { "command": "C:\\Program Files\\Example\\status-line.ps1" } }
```